# Questions about mismatched numbers in a `/pre-meeting` prep doc

These answers describe the `/pre-meeting` skill in Anthropic's Claude for Financial Advisors plugin, which draws on a custodian, a portfolio platform and alternative investment (alts) platforms.

**Why don't the custodian's balances appear next to the portfolio platform's?**
The two systems overlap, so the skill splits the custodian's schema into a shared group and a custodian-only group. The advisor is asked once which system is the book of record, and shared figures come from that system only. One system's balances and holdings therefore never sit beside the other's.

**Is it a problem when the two systems' balances are dated differently?**
The skill regards different as-of times as lag. If a difference matches the gap between the times, it is expected and doesn't count as a material conflict. Each figure's as-of date is shown beside it.

**What if an alts platform's total doesn't line up with the custodian's totals?**
That gap isn't a conflict either, because the two hold different assets. Claude is told never to drop the alts total on account of it.

**Can alternatives at the custodian be merged with the held-away alts figures?**
They cannot. Alternatives among a custodian's positions aren't held away, and the held-away check returns a count or the platform's totals without fund names, which rules out fund-by-fund matching. Claude notes them on the held-away alts line, cites both systems and never adds them to the check's figures. If no alts platform was read, they are listed with the custodian's other holdings, cited to the custodian.

**May Claude estimate capital calls the platform doesn't supply?**
No. The line states that the platform doesn't give them, using its words where the read quoted any. Deriving a schedule from an unfunded commitment is forbidden, as is writing "none" the platform didn't say.